A week after rolling out a pre-edit check through the Enterprise Admin Console, Devraj notices that one game studio programmer never triggers it, although that programmer's Claude Code sessions work normally through the studio's connection.

An old installation would explain this. The `hooks` and `statusLine` settings in the JSON on the console's **Claude Code** page require Claude Code 2.1.336 or later. Earlier versions ignore both settings and still use the organization's connection, so the programmer keeps working with no check and no company status line.

Devraj can close the gap by setting `requiredMinimumVersion` in the computer's managed settings. That setting stops the Claude Code versions that ignore the hooks from starting. It belongs in the managed settings on the computer, which are separate from the JSON that the console delivers.